**Troubleshooting a Claude Code session**

Match the problem to the command. If the work took a wrong turn and you want the code and the conversation returned to a checkpoint, use `/rewind`. Installation or configuration trouble calls for the setup checkup, which can repair what it diagnoses and is started with `/doctor`. Issues that show up at runtime are diagnosed by `/debug`. To report a bug in Claude Code with the session's context included, run `/feedback`.